Over two years, a hiking-permit assistant has collected home-made plumbing around its Claude calls: a class that traces requests, a custom sign-in step, and small callbacks that log traffic. For the move to the `anthropic` Python SDK 1.x, the developer swapped the client object given to `Anthropic(...)` and considered the work done.

That covers only the outermost layer. Version 1.x is built on `httpx2`, the maintained fork of `httpx`, and the project's own middleware has to be re-based onto it too. A transport subclass changes its parent class:

```python
# Before
class TracingTransport(httpx.BaseTransport): ...

# After
class TracingTransport(httpx2.BaseTransport): ...
```

The sign-in step, written as an `httpx.Auth` flow, moves to the `httpx2` equivalent. The logging callbacks registered through `event_hooks` need their type annotations updated as well. Because the fork has the same classes and behaviour, these edits change which package the names come from.